**How to split and sort plugin activity in the Claude organization Analytics API**

These steps shape a plugin report from the Analytics API for Claude organizations.

1. **Know the row.** Plugin data comes as `AnalyticsPluginActivity` objects, each holding per-plugin install and invocation activity for a given day.

2. **Choose a grouping dimension.** The `AnalyticsPluginGroupBy` type allows `"product"`, `"rbac_group_id"` or `"user_id"`. Skill activity offers the identical choices through `AnalyticsSkillGroupBy`. To split plugin rows by user, pass:

```
group_by[]=user_id
```

3. **Read the cut from the flat key.** With that grouping, every row stands for one (plugin, user) pair, and the `user_id` key says which user it is. Grouping by `rbac_group_id` gives (plugin, group) rows, and grouping by `product` gives (plugin, product) rows, each identified by the flat key of the same name. Counts apply only to the cut in that row.

4. **Decide the sort direction.** The `AnalyticsOrder` type takes one of two values:

```
AnalyticsOrder = "asc" or "desc"
```

The direction applies to `order_by` when you set it. When you omit `order_by`, it applies to the endpoint's default sort field.

5. **Account for the defaults.** For the endpoint's sort column, the direction defaults to `asc`. When `order_by` names a metric, the default switches to `desc`, which produces a top-N ranking with the largest values first. To see the smallest values of a metric first, specify `asc` yourself.